Handling queued sessions after a webhook takes two pieces in a Go worker for a self-hosted Claude Managed Agents environment, because the SDK has no `RunOne` convenience. One piece claims work: a poller given `EnvironmentID` and `EnvironmentKey`, plus `BlockMs: param.Null[int64]()`, `ReclaimOlderThanMs: param.NewOpt[int64](2000)`, `Drain: true` and `AutoStop: param.NewOpt(false)`. The other piece, `worker.HandleItem`, services each item that `poller.Next()` advances to. Those settings are fields of `environments.WorkPollerOptions`, and the constructor that accepts them after `ctx` and `client` is `environments.NewWorkPoller`.